**How can a test see what my mod wrote to `$.store`?**

*My Claude Code mod saves a counter in `$.store`. In `claude plugin test` I want to assert on the saved value. Where do I read it from?*

Back the store with a `Map` that the test owns. Register stubs, meaning handlers that answer in Claude Code's place, for the `store.get` and `store.set` events. Reads come out of the Map and writes go into it, so you can inspect it afterward:

```typescript
const saved = new Map<string, unknown>()
on('store.get', ($, e) => ({ value: saved.get(e.key) }))
on('store.set', ($, e) => {
  saved.set(e.key, e.value)
  return { value: undefined }
})

// ...mount the pane and press the button twice...

expect(saved.get('count')).toBe(2)
```

`$` and `on` are the two arguments of the test body, as in `async ($, on) => { ... }`.